**Finance wants the bill down, product wants quality no worse than Claude Fable 5. Which effort level on Claude Fable 5.1 do I test?**

Try `medium` first. At that effort level, Claude Fable 5.1 gives results that roughly match Claude Fable 5 at lower cost. Depending on the workload, `low` may be enough too, but step down to either level only where your own evals confirm that quality holds. Keep the other end of the range in view: Claude Fable 5.1 improves on Claude Fable 5 across effort levels, and the gains are largest at the higher settings. For tasks where extra capability matters most, those higher levels are where the upgrade shows most clearly.